A team that has brought Claude into its Slack workspace has the option of adding connections to it. Instructions for doing so are published on claude.com as a topic separate from the first setup. The product that accepts these connections is Claude Tag, which Anthropic offers so that team members can tag Claude in Slack and delegate work in the open.